**Q: Poking around Claude Code's plugins folder. What are these JSON files and `mcpb/`?**

All of them sit under the plugins root, `~/.claude/plugins` unless `CLAUDE_CODE_PLUGIN_CACHE_DIR` is set:

| Item | Contents |
| :- | :- |
| `installed_plugins.json` | The record of the plugins Claude Code has installed |
| `known_marketplaces.json` | The record of the marketplaces it has fetched |
| `known_marketplaces_claudeai.json` | The record for a marketplace hosted on claude.ai, used instead of `known_marketplaces.json` |
| `flagged-plugins.json` | Plugins flagged as removed because their marketplace delisted them |
| `mcpb/` | Files extracted from the MCP bundles that plugins declare |

The `mcpb/` folder requires Claude Code v2.1.324 or later.